Before sending his first change to an open-source PHP project, a freelance developer named Idris wants to catch mistakes that can be found without running the code. He also wants his spacing and style to match the rest of the files.

The project is the Anthropic SDK for PHP, in the GitHub repository anthropics/anthropic-sdk-php, and its CONTRIBUTING.md names a tool for each job. PHPStan does static analysis, which means examining code without executing it. PHP CS Fixer does the formatting. The repository provides one script to lint and another to format.

To lint, Idris runs:

```sh
$ ./scripts/lint
```

To format, he runs:

```sh
$ ./scripts/format
```

These two commands are the ones the anthropic-sdk-php guide gives contributors for linting and formatting.